**How was the day laid out at Code w/ Claude 2026 Tokyo? I'm curious whether people could just walk up to demos and office hours.**

On the agenda that included the workshop "Tool, skill, or subagent? Decomposing an agent that outgrew its prompt," scheduled sessions came in three kinds: Founder stage sessions, Builder stage sessions, and workshops. Myrealtrip's Wonjin Hur, for instance, was listed on the Founder stage, and Jason Tangen of the University of Queensland on the Builder stage. Demos and office hours ran all day alongside them, with different rules for each. Attendees could drop by a demo between sessions, but office hours required signing up in advance.